Where did a suspicious answer from Claude go off track? A flawed step of logic or a bad assumption may be visible in the summarized reasoning carried by the `thinking` blocks, which a developer gets by using thinking with `display: "summarized"`. Reading those blocks when a result seems incorrect is called chain-of-thought verification. It is an advanced technique against hallucinations (false or context-inconsistent output), and critical information should be validated even when it is in use.